**What Anthropic publishes about Claude Opus 5.6**

Several kinds of public material describe Claude Opus 5.6, which was released on December 21, 2026. They answer different questions, and knowing which is which saves a developer from looking in the wrong place.

The *system prompt* that Claude Opus 5.6 runs with on claude.ai and in the Claude apps is published. It appears among the system prompts in the Claude Platform release notes. A developer who wants to know what instructions the model has in those products can read the text directly.

Despite the similar name, the *system card* is a separate document with a separate purpose. It covers safety evaluations and deployment decisions for Claude Opus 5.6, and it is hosted on anthropic.com. The launch post for the model is on the same site.

A third kind of material concerns naming. "Model IDs and versioning" describes how model IDs, aliases, and pinned snapshots work. The ID depends on the platform: Claude Opus 5.6 is `claude-opus-5-6` on the Claude API, Microsoft Foundry, and Claude Platform on AWS, while on Amazon Bedrock (bedrock-runtime) it is `global.anthropic.claude-opus-5-6`.

Finally, there is guidance on selection. "Choosing the right model" addresses how to weigh a model's capabilities against its speed and its cost. For Claude Opus 5.6, the base cost is $4 per million input tokens and $20 per million output tokens, and its comparative latency within the current lineup is rated moderate.